Placing a `failed` result in `messages` depends on what follows the call's last result. With async tools on the Claude Messages API, a `failed` result ends a `running` call early. If no response from Claude comes after the call's last result, the application replaces that result instead of adding a second one. The replaced result may be a progress update, meaning a later `running` result that carries partial output. In that case its output has to be kept in the new result, or it's lost.